Each game annotated by a chess-analysis service written in Go shows two trace entries for a single Claude request. The developer has been hiding one of them with a dashboard filter. One entry comes from an instrumentation library that the team added earlier, and the other comes from the Anthropic SDK itself.

OpenTelemetry spans, the trace records for requests, are on by default in the Anthropic SDK. They can be turned off for one client, and another library that already traces the SDK is a typical reason to do so. In Go, he gives that client `option.WithoutOpenTelemetry()`. The Rust equivalent is `.open_telemetry(false)`, and Python looks like this:

```python
quiet_client = Anthropic(open_telemetry=False)
```

An environment variable also disables the spans without a code change:

```bash
ANTHROPIC_OPEN_TELEMETRY=false
```

With the SDK's own spans off, the filter can go.